A school timetabling agent has a tool that queries the room-booking database. When that database is down, the tool's error travels straight back to Claude and the conversation carries on. The developer would prefer to halt the run and show the office staff a maintenance notice.

She is using the tool runner, the beta SDK helper that executes tools and feeds results to Claude automatically, and she doesn't have to abandon it. The runner supports error interception: her code can inspect the tool result before it returns to Claude. The helper is named `generate_tool_call_response()` or `generateToolResponse()`, depending on the SDK.

Inside an iteration she calls it and examines the result. If it shows the database failure, she can stop the loop early or handle the error herself. This is an SDK helper, so no API parameter is involved.